**Why per-server authorization suits enterprises poorly**

When every employee must authorize every Model Context Protocol (MCP) server one at a time, the process adds friction and goes around existing security controls. Many organizations already have a centralized identity provider (IdP) whose policy applies to all of their applications. The mismatch between that setup and the core MCP authorization pattern is a gap handled by the authorization extensions in the ext-auth repository.